While testing the new endpoint that her developers use for Claude Code, Aisha sees that it completes handshakes with TLS 1.0 and 1.1 clients. A colleague had created the listener with only a port and a certificate.

The endpoint is Claude apps gateway behind an internal Application Load Balancer (ALB). When `--ssl-policy` is omitted, the listener falls back to the legacy `ELBSecurityPolicy-2016-08` default, which still accepts TLS 1.0/1.1. Anthropic's worked AWS example for ECS Fargate, which is not a supported production deployment, pins a modern TLS floor with `ELBSecurityPolicy-TLS13-1-2-2021-06`:

```bash
aws elbv2 create-listener --load-balancer-arn "$ALB_ARN" \
  --protocol HTTPS --port 443 \
  --ssl-policy ELBSecurityPolicy-TLS13-1-2-2021-06 \
  --certificates CertificateArn=<your-acm-certificate-arn> \
  --default-actions Type=forward,TargetGroupArn="$TG_ARN"
```

The listener serves HTTPS on port 443 with Aisha's own ACM certificate. `$ALB_ARN` identifies the load balancer, and `$TG_ARN` identifies the target group that points at the gateway.